`id`, `name` and `input` are the fields that a `tool_use` block shows when it opens in a Claude Messages API stream. Only the first two are usable at that point. In an example from `claude-opus-5`, the `id` begins with `toolu_` and the `name` is `get_weather`, while `input` is the empty object `{}`:

```sse
event: content_block_start
data: {"type":"content_block_start","index":1,"content_block":{"type":"tool_use","id":"toolu_01T1x1fJ34qAmk2tNTrN7Up6","name":"get_weather","input":{}}}
```

The actual arguments must be collected from the `input_json_delta` events that come next.